The claude.com changelog entry for `claude plugin eval` includes an image of a terminal running the command. In that example, a single evaluation case is scored twice: it gets 1.00 with the plugin and 0.33 without it. Those numbers belong to one illustrated case. The command itself runs a plugin's eval suite against Claude Code and returns scored results.